**Q: Before I wire anything up, could I see what one role actually looks like in the JSON? I want to build a mock.**

Here is an example role from the `data` array of the Claude API's List RBAC Roles endpoint (`GET /v1/organizations/rbac_roles`, Claude Enterprise organizations only):

```json
{
  "id": "rbac_role_016J8xVtKpDq3Wy9ZmN2hR4s",
  "created_at": "2024-10-30T23:58:27.427722Z",
  "display_name": "Project Editor",
  "source": {
    "type": "built_in"
  },
  "type": "rbac_role",
  "updated_at": "2024-10-30T23:58:27.427722Z"
}
```

This role is named "Project Editor" and is built-in, as `source.type` shows. Note that `source` is a nested object and not a plain string. The timestamps are RFC 3339 datetime strings. Have your code reference the `id`, since Anthropic may change a built-in role's `display_name`.